Ingrid, a platform engineer, is porting a session cleanup job from AWS to Google Cloud. The AWS version names the workspace in a header, and she is looking for where that value belongs on the other cloud.

The job calls the beta Delete Session Resource endpoint for Managed Agents, and Anthropic's two cloud examples place the workspace differently. On Claude Platform on AWS, it is a header:

```bash
-H "anthropic-workspace-id: $ANTHROPIC_AWS_WORKSPACE_ID"
```

On Google Cloud (Anthropic managed), the workspace ID is a segment of the URL path, and the example sends no workspace header:

```
https://claude.googleapis.com/v1/projects/$ANTHROPIC_GOOGLE_CLOUD_PROJECT/locations/global/workspaces/$ANTHROPIC_GOOGLE_CLOUD_WORKSPACE_ID/invoke/v1/sessions/$SESSION_ID/resources/$RESOURCE_ID
```

Ingrid builds `workspaces/$ANTHROPIC_GOOGLE_CLOUD_WORKSPACE_ID` into the Google Cloud URL and keeps the header for AWS. Both versions of her DELETE request still send `anthropic-version: 2026-10-21` and `anthropic-beta: managed-agents-2026-04-01`.